Multimodel strategies on the Claude Platform exist to spend frontier intelligence on a workload's hardest tasks without paying frontier rates for the rest. They target the tail because spend concentrates there even when no task fails. In a 20-problem WideSearch run measured by Anthropic, two problems carried 43% of the spend, and the cheapest half of the problems accounted for 10%.